When Block lets a model open pull requests, review code or query its logs and analytical databases, protection inside the model matters most, according to Head of AI Capabilities Bradley Axen. Speaking to Anthropic in October 2026, he pointed to the tuning that keeps Claude Fable and other frontier models from taking part in dangerous activities, together with Anthropic's safety classifiers. He grouped both under the label of the model's built-in safeguards and described them as critical.